**Where engineering context lives, according to Anthropic**

Bug reports, feature requests and engineering discussion often sit in Slack, and Anthropic counts them as critical context around engineering work. That observation was the company's stated rationale for a feature it announced on December 8, 2025, under the heading "From discussion to implementation." The feature was the Claude Code and Slack integration, which allows tasks to be delegated to Claude Code directly from Slack.